# One tool call, from signature to downstream tool

Follow a single MCP call through self-hosted Claude Managed Agents with agent identity turned on. The agent's definition contains this entry:

```yaml
mcp_servers:
  - type: url
    name: tickets
    url: https://mcp-gateway.example.com/tickets
    auth:
      type: agent_token
      audience: https://mcp-gateway.example.com
```

**At the server.** Because the entry has an `auth` field of type `agent_token`, the server signs a fresh JSON Web Token (JWT) naming the agent. This happens for every tool listing and every tool call. The token travels as `Authorization: Bearer <token>`, taking the place that a vault credential would otherwise fill.

**At the gateway: the key.** The receiving gateway reads `kid` from the token's header and finds the key with that ID in the published key set. The set lives at `<issuer>/.well-known/jwks.json`, unless the server sets `jwks_uri`, in which case it is at that URL. The signature must verify under that key, and for an RSA key the algorithm is `RS256`.

**At the gateway: the contents.** The header's `typ` must be `agent+jwt`. Among the claims, `token_use` must be `agent`, `iss` must equal the issuer URL, and `aud` must equal the gateway's own audience. The `exp` time must lie in the future, and `iat` must not. An access rule must also allow the token's `agent_id`.

**Across requests.** A new token is signed per listing or call, not per HTTP request. One call can take several requests that carry the same token, so the gateway accepts a `jti` value that it has already seen.

**Past the gateway.** The token's trip ends here. The gateway calls the ticket tool with its own credential and never passes the agent token on.